Picture a privately addressed Git host whose DNS records are managed by another party. Adding its name to `git.private_hostnames` isn't the right move on a self-hosted Claude Managed Agents server, since you don't control what the name points to. Refer to the host by IP address in two places instead. One is the `git.allowed_hostnames` list in the settings file, and the other is the repository URL that you give when attaching a repository to a session.